The Kit MCP, which connects Claude to an account at the creator email marketing service Kit, lists eight tools whose names start with `bulk_`:

- `bulk_add_subscribers_to_forms`
- `bulk_create_custom_fields`
- `bulk_create_subscribers`
- `bulk_create_tags`
- `bulk_delete_tags`
- `bulk_remove_tags_from_subscribers`
- `bulk_tag_subscribers`
- `bulk_update_subscriber_custom_field_values`

Going by their names, these tools work on subscribers, forms, tags and custom fields in bulk.